A coding workshop runs for a single afternoon, and the instructor needs access to Claude that lasts about that long. His colleague, who maintains a month-long pilot, needs something longer, and a third teammate has a project whose length fits no round number. All three ask how long a new credential can be made to last.

The Claude Console offers three kinds of expiration choice when someone creates an API key or an Admin API key. One is a preset, of which there are four: 3 hours, 1 day, 7 days, or 30 days. Another is a custom duration. The last is Never, which gives the key no end date.

The instructor can pick 3 hours, the pilot owner 30 days, and the third teammate a custom duration. If their organization has a maximum expiration policy, durations are limited to that maximum and Never is unavailable.